The DNS for a library reading-list curator is run by an outside IT firm that answers requests slowly. The developer isn't ready to launch for another two weeks, but she'd like to send the firm whatever it needs today.

She can. Her product is a Linked billing app in the Claude Platform OAuth beta, and publishing it can require a DNS TXT record showing that she controls the app's domain. The record isn't available only at submission time. The checklist on the app's page in the Claude Console includes a **Prove your domain** step, where she can set the homepage and collect the record ahead of publishing.

Starting early pays off because a DNS change can need as long as 48 hours to take effect, on top of the firm's delay. She needs the Admin role in her organization to do this.